**Decide how to collaborate and what to share before handing over work**

Two questions come ahead of any handover of research to an AI. How will you and the AI work together, and which data are you comfortable letting it see? Settling both first gives a scientist a collaboration plan and a personal set of sharing rules. This ordering, with planning before the AI receives anything, is what Claude Academy's beta course AI Fluency for Scientists recommends under the heading "Lay the groundwork."